The ticket sorter for an accounting software vendor reads Claude's answer by position, always taking the first item in the response. Its developer has now set `thinking: {"type": "adaptive", "display": "summarized"}` to see how labels were reached, so some responses contain `thinking` blocks and others, for simple tickets, have none. Selecting by type is the better match.

A Claude API message holds a list of content blocks in `message.content`, and each block has a `type`. With the Python SDK, pick the first block of type `text`:

```python
summary_and_intent = next(
    (block.text for block in message.content if block.type == "text"), ""
)
```

The generator passes over every block that isn't text. The second argument to `next()`, an empty string, is returned when no text block exists, so the later code that searches for the `<summary>` and `<intent>` tags always receives a string.